Whenever its playlist agent has a command refused, a community radio station's backend tears down the job, starts over and offers the station manager a "force it" link. Neither step matches how Claude Managed Agents (beta) behaves. Under the `auto` permission policy the server evaluates each tool call, and when it rates one as high-risk it denies that call alone. The agent receives an error tool result, with `is_error` set to `true` and the content `Permission to use {tool_name} has been denied.` For the shell tool, that reads `Permission to use bash has been denied.`

The session keeps running afterward, so the restart logic can be removed. The link should go too, because a client has no way to override this denial. If the manager wants to be the one who decides on a tool's calls, configuring `always_ask` on that tool makes each call wait for approval.